**`~/workspace` for Mac workers**

`~/workspace` serves as the working directory when a Claude Managed Agents self-hosted worker (beta), the `ant` process that runs tool calls on your host, is started on macOS. It substitutes for `/workspace`, which `mkdir` can't create because the macOS root volume is read-only.

```bash
mkdir -p ~/workspace
ant beta:worker poll --workdir ~/workspace
```

An agent that uses skills needs one more change: put the directory's full path, which `echo ~/workspace` prints, in the agent's system prompt.